# Byte Layout: What SHA-256 Receives for a Transparency Log Leaf

Anthropic's Access Transparency transparency log (beta, read through the Compliance API) is a Merkle tree hashed as RFC 6962 specifies. Two single bytes come before the JSON in every leaf hash input, and they do different jobs.

| Position | Content | Part of |
| --- | --- | --- |
| 0 | `0x00` | RFC 6962 leaf prefix, outside the entry |
| 1 | `0x01` or `0x02` | The entry: schema version |
| 2 onward | UTF-8 JSON | The entry: that version's fields |

The JSON holds the version's fields exactly as the Activity Feed serves them, in RFC 8785 (JSON Canonicalization Scheme) form: keys sorted, insignificant whitespace absent, escaping minimal. It never contains a number. Interior nodes use the prefix `0x01`, which is unrelated to schema version `0x01`.

In Go, with `crypto/sha256`:

```go
func leafHash(version byte, canonical []byte) [32]byte {
	entry := append([]byte{version}, canonical...)
	return sha256.Sum256(append([]byte{0x00}, entry...))
}

func nodeHash(left, right [32]byte) [32]byte {
	buf := append([]byte{0x01}, left[:]...)
	return sha256.Sum256(append(buf, right[:]...))
}
```

Pass this line as `canonical`, with no trailing newline:

```json
{"accessed_at":"2025-07-08T18:39:58Z","accessor_department":"Trust & Safety","actor":{"email_address":null,"type":"anthropic_actor"},"created_at":"2025-07-08T18:40:00Z","id":"activity_01GPXmAhizavrUuoXNn3tzeA","organization_id":"org_015gtSHLz269eTwgrH8NX5yk","organization_uuid":"25f6429a-3293-49bf-afed-cb312911554b","reason_code":"safety_review","resource_details":{"id":"msg_01HXAMPLE12345678","parent":null,"type":"message"},"type":"anthropic_access","workspace_id":"wrkspc_01PaGUP2rbg1XDh7Z9W1CEpd"}
```

Expected base64 results:

- Version byte `0x01`: `6ro7vTcFq+sYDZiiGvZaFetUIoMSLig3DGDrCKK1HFU=`
- Version byte `0x02`: `1iKC1LbEakcNTfp8OwW4LtItQu4+/K/pzaDDLVIA5XE=`

Inserting `"user_profile_id":"uprof_01H7Z9W1CEpdPaGUP2rbg1XD"` between `type` and `workspace_id` gives an event that is rebuilt under `0x02` alone, with hash `onAlpkDfdXmHPvbffiTpHAgBacf/mJCzTfNDibDrYp4=`.